**Querying Claude token usage with a gcloud access token**

A token from `gcloud`, in place of an Anthropic API key, authenticates token usage queries when Claude runs on Google Cloud (Anthropic managed). The header is built inline:

```bash
-H "Authorization: Bearer $(gcloud auth application-default print-access-token)"
```

With the project held in `ANTHROPIC_GOOGLE_CLOUD_PROJECT`, the GET request is sent to this address:

```text
https://claude.googleapis.com/v1/projects/$ANTHROPIC_GOOGLE_CLOUD_PROJECT/locations/global/claudeOrganization/invoke/v1/organizations/analytics/usage
```

That URL is the Google Cloud route to Get Token Usage By Dimension, an analytics endpoint that is in beta.